**Which calls set `e.isReadOnly`**

`e.isReadOnly`, available in a Claude Code mod's `tool.check` hook from Claude Code v2.1.304, is `true` when the tool reports a call as read-only. Tools such as Read, Grep, Glob, and WebSearch report every call that way. Bash does so when the command passes Claude Code's built-in read-only command check. An MCP tool does so when its server sets the tool's `readOnlyHint` annotation to `true`.